**Q: My Python `tool_runner` loop stopped partway through a long image-analysis turn with `stop_reason == "pause_turn"`. Isn't the runner supposed to handle that for me?**

Not according to the Claude Cookbook zoom-tool recipe published on November 22, 2025. The API can pause a very long turn server-side, which it signals with `stop_reason == "pause_turn"`, and the recipe notes that the Python SDK's beta tool runner (`client.beta.messages.tool_runner`) did not yet resume such turns itself. Your code has to replay the transcript so far, append the paused assistant message, and start a new runner. The recipe caps re-entries at five. Here `zoom` is your `@beta_tool` function and `messages` starts as your user message:

```python
for _reentry in range(5):
    runner = client.beta.messages.tool_runner(
        model=model,
        max_tokens=8192,
        tools=[zoom],
        messages=messages,
        max_iterations=20,
    )
    final = runner.until_done()
    if final.stop_reason != "pause_turn":
        break
    snapshot = {}
    runner.set_messages_params(lambda params, _out=snapshot: (_out.update(params), params)[1])
    messages = [*snapshot["messages"], {"role": "assistant", "content": final.content}]
```